Incorrect legal entity names are the most common signing error, according to the tips in one skill of Anthropic's legal plugin. For that reason, the names deserve a careful check before a document is sent for signature. This claim and its accompanying advice appear as the first of three tips in /signature-request, the e-signature routing skill in the anthropics/knowledge-work-plugins repository.